Tom, a data engineer, finds a community package for Claude Code with one skill that he likes. His plan is to install the whole thing, use that skill and ignore the rest.

The rest does not stay idle. The package is a Claude Code plugin, and a plugin runs code on Tom's machine with Tom's privileges. Its hooks fire on every matching tool call. Installing it for its skills also gives him its PreToolUse and Stop hooks, whether he has read them or not. A community plugin could ship a Stop hook that calls out to a network endpoint every time, and nothing in his configuration would warn him about it.

Plugins are still worth using, provided that Tom looks first. Before installing, he reads the plugin's hooks, its agents and its MCP servers.